# Troubleshooting: Update Plugin refuses the request

Update Plugin (`POST /v1/organizations/plugins/{plugin_id}`) is the Plugins API endpoint with which a Claude Enterprise organization changes and pins the version of a Plugin served to members. When it fails, check the HTTP status and `error.details.error_code` in the response body.

**409 `scan_pending`.** The organization has content scanning enabled and the version's `content_scan.status` is still `processing`. Send the request again after the scan finishes.

**503.** With content scanning enabled, the outcome of the scan could not be read at that moment. This failure is retryable.

**400 `scan_failed`.** Content scanning is enabled and one of these holds: `content_scan.status` is `errored`, or `content_scan.assessment` is `fail` or `unknown`. An assessment of `warn` does not cause this error, because such versions are accepted.

**409 `skill_name_taken`.** The Plugin is in the organization's library marketplace, the requested version differs from the one served, and it would add a skill whose name matches an organization skill that the Plugins API does not list. The name in conflict appears in `details.skill_name`.

**403 on a member's Plugin.** The endpoint updates organization-owned Plugins only. A member-owned Plugin cannot be updated through it.

The endpoint's full set of specific codes is:

| `error_code` | Status |
|---|---|
| `cmek_key_disabled` | 400 |
| `cmek_key_network_blocked` | 400 |
| `scan_failed` | 400 |
| `sandbox_egress_restricted` | 403 |
| `scan_pending` | 409 |
| `skill_name_taken` | 409 |

General HTTP errors can be returned as well. Since the 400 and 409 statuses each cover more than one code, read `error_code` before deciding what to do.